**Questions and answers on the clinical-note-extract rules**

The clinical-note-extract skill, in Anthropic's experimental Claude for Healthcare plugin (not validated for clinical use), gives its extraction workers 7 hard rules. Its README reports an evaluation on traps, which are types of extraction mistake, scored with and without those rules.

**How do the rules change the handling of assertions?**
A negated finding gets `presence: absent`, and the negation score rose from 1/3 to 3/3. The family_history trap went from 0/1 to 1/1. The phrase "no family history of X" becomes `absent` plus `family_member`, a pair no flat enum can express, and multi_axis rose from 0/2 to 2/2. An indication such as "for DVT prophylaxis" is marked `temporality: hypothetical`, taking indication_vs_finding from 0/1 to 1/1.

**Which procedures do they enforce?**
A drug class the note doesn't state is not emitted (parametric_leak, 2/3 to 3/3), and concatenated notes are refused (batched_refusal, 0/1 to 1/1).

**Where did the rules make no difference?**
Scores were already full on causal_inversion, hypothetical, historical, uncitable, required_fabrication, identifier_fabrication, partial_date, unit_confusion and redaction. The README's conclusion, given without naming the model version tested, is that the bare model already won't fabricate identifiers, dates or required fields.

**How firm are these numbers?**
They come from one run, with N=1 per trap for most rows. The README says to expect ±1 variance across runs.

**Is there sample material to try?**
The skill ships a synthetic pulmonology note and the sample schemas `pft.json` and `ade.json`. The prompt "Use clinical-note-extract on the sample PFT case" starts the example.